**Case study: trimming the cost of routine Messages API requests to Claude**

A developer runs an order-status chat on the Claude API and notices more output tokens than the short answers explain. Her requests never mention `thinking`, the field that configures Claude's reasoning before an answer.

The first finding is that leaving the field out does not leave the feature out. The Messages API has thinking on by default, and a developer has to set `thinking` to enable it only on a model where it is off by default. By default the response also omits the text of the reasoning, yet all thinking is billed as output tokens, seen or unseen.

She weighs two remedies.

1. *Turn thinking off.* The setting is `thinking: {"type": "disabled"}`, and it takes effect only on models that accept that value. Changing the thinking type between requests also makes cached messages miss.
2. *Lower effort.* Effort determines how many tokens Claude spends on a response, so she can keep the same model and exchange some depth for faster, cheaper replies.

She chooses effort, the better first step, and plans to raise it again if hard questions start to get shallow answers.

A second finding concerns long chats. Earlier thinking blocks, the parts of a response that carry the reasoning, remain in the conversation and count as input. Thinking uses part of the context window, and the set of earlier blocks that is kept depends on the Claude model in use. For the longest conversations she adds thinking block clearing, which frees that space.